**The `system` parameter**

`system` holds the system prompt in the beta Messages API (`POST /v1/messages`). A system prompt is a way of providing context and instructions to Claude, such as specifying a particular goal or role. The parameter is optional, and its value can be either a single string or an array of text blocks.

```json
"system": "You are a patient chemistry tutor."
```